**Steps-style prompts for Claude**

A steps-style prompt writes out the usual method as instructions for Claude to follow. AI Fluency for Scientists, a beta course on Claude Academy, illustrates it with the task of choosing genes for a screen on primary cilia, the antenna-like structures on cells:

```
Search for recent review papers on primary cilia formation in human cells. List the genes they mention. Rank the genes by how many papers mention them. Give me the top 15 in a table, with a one-line reason and a citation for each.
```